A finance director at a logistics company sees the monthly Claude bill next to a chart of tokens consumed and cannot tell whether the money was well spent. A high token count could mean waste or a great deal of finished work.

Anthropic addressed this question in "A guide to cost visibility and control in Claude," published on August 4, 2026. The guide explains how IT admins can use the available controls to see and manage what Claude costs, and it offers best practices for deciding where to spend. Its starting recommendation is to measure AI's cost-per-outcome, instead of token consumption, as the primary metric of value. For the finance director, that means asking what each completed piece of work cost, rather than judging by how many tokens were used along the way.